**Say `find` matches nothing and my driver hands back `""`. Does Claude get a blank result? Also curious whether `left_click` is allowed to add a note.**

An empty string is shown to Claude as `(empty)`. That rule covers the six string members of a browser toolset driver (beta, Anthropic Python and TypeScript SDKs): `read_page`, `get_page_text`, `find`, `read_console`, `read_network` and `javascript_exec`. Each returns a string, and Claude reads a non-empty one as returned.

Yes, `left_click` can add a note. Any member outside the string group, the image pair (`screenshot`, `zoom`), `navigate` and the four tab members returns either nothing or one line of text. Claude reads a short confirmation such as `Clicked.`, then your returned line in a text block of its own.